Email and cloud storage are the two connector categories for which Anthropic's Customer Support plugin, in the knowledge-work-plugins GitHub repository, lists no other options; a dash fills that column of its connector table for both. Plugin files refer to these categories with the placeholders `~~email` and `~~cloud storage`, each meaning the tool that the user connects. The same included server is given for both of them, and it is Microsoft 365.